An account executive is about to call a client and wants to know what that client is currently subscribed to, with a look at one particular payment attempt as well. He checks which tools the Chargebee plugin for Claude lists for those records. Three are subscription lookup tools and one is a payment intent tool:

```
subscription_lookup-retrieve_subscription_tool
subscription_lookup-list_subscriptions_for_customer_tool
subscription_lookup-list_subscriptions_tool
payment_intent_lookup-retrieve_payment_intent_tool
```

By name, the subscription tools retrieve a subscription, list the subscriptions for a customer and list subscriptions generally, so the second fits his question about a single client. The `payment_intent_lookup` group contains only the last tool, which is named for retrieving a payment intent. The Chargebee plugin connects Claude to live subscription and payment data.